Every database behind a museum's audio-guide app is encrypted with a key created in the museum's own cloud account. When the developer adds a Claude-powered tour assistant, she wonders whether data stored on Anthropic's side can follow the same habit, or whether she has to leave that part to Anthropic's keys.

Customer-managed encryption keys (CMEK) cover this case. The organization creates a key in its own AWS KMS, Google Cloud KMS, or Azure Key Vault, and Anthropic uses that key to encrypt certain data at rest that Claude stores. The word "certain" matters: the product in use decides what the key encrypts and what stays under Anthropic's key. To begin, the museum contacts its Anthropic account team, since CMEK is optional and is turned on for eligible organizations. It then creates the key in whichever of the three services it chooses.